Seeing a literal `${API_BASE_URL}` in Claude Code's description of an MCP server is expected for servers configured at local, project, or user scope, because references are printed by name instead of by resolved value. For servers that an organization provides through its `managedMcpServers` setting, the display is reduced to the URL's host. The places that follow these rules are the URL or command line in a server's `/mcp` detail view and the output of `claude mcp list` and `claude mcp get`.